**Where a left click lands**

The location of a left mouse click in the Claude Messages API's `computer` toolset depends on whether `coordinate` is present. With it, the button is clicked at that (x, y) pixel position. Without it, the click falls at the place where the cursor already is. This rule describes the input of the `left_click` action, whose type is `ComputerLeftClickInput`.

```
input: ComputerLeftClickInput
```